**WiX Stores Sales & CRO - Automations.app: an overview**

WiX Stores Sales & CRO - Automations.app is a plugin listed in the Claude marketplace at claude.com/marketplace/plugins. Its stated job is to audit a Wix Stores URL and find what is costing that store sales. The "CRO" in its name stands for conversion rate optimization, the work of raising the share of visitors who complete an action such as a purchase or a signup.

According to its listing, the plugin is made up of ten skills. Between them they cover seven areas:

- mobile conversion rate optimization
- product pages
- checkout drop-off
- coupon profitability
- spin-to-win and exit-intent popups
- embedded signup forms
- email marketing

The listing also describes work that goes past the audit itself. The plugin can draft abandoned-cart flows and post-purchase flows for Wix Automations, where a flow is a sequence of messages set off by a shopper's action. It can measure popup lift, meaning the gain attributable to a popup. It can also plan cross-sells for Wix Bookings.

One disclosure in the listing bears on how the plugin's output should be read. Its results may recommend a free signup for Poptin's own service, or they may mention Poptin's paid plans. The wording is "may", so the listing does not say that every result will contain such a recommendation, only that a store owner can encounter one.